Working on a wedding-planning assistant, a developer opens a dedicated terminal for an administrative sign-in. She believes her editor's built-in terminal is unaffected and keeps running `ant` commands there.

It is affected. On Claude Platform, `ant auth login --profile admin --admin` makes `admin` the CLI's active profile, and her other shells use that profile too. Until she switches back, clients in those shells that rely on the active profile, such as the `ant` CLI, can run as an admin with the organization-wide `org:admin` scope.

She should record where she started before signing in:

```bash
# An asterisk marks the active profile
ant profile list
```

When the Admin API work is complete, she undoes what the sign-in commands changed, and that cleanup includes restoring the active profile she noted.